The manager of a touring string quartet wants a tool that compares fares for the group's season. Some engagements need a single outbound journey, some a trip there and back, and others a chain of several cities. Checking carriers one by one takes her hours, so she asks a programmer for help.

The programmer's fit is `flight-search` in Amadeus Travel Builder, the Claude plugin made by Amadeus. Its marketplace listing says the component is for writing application code that calls the Amadeus Travel Builder APIs to search flights, "returning priced offers from multiple airlines in a single call." It covers one-way, return and complex multi-city searches.

Those three search types correspond to the quartet's three kinds of trip. Each call brings back priced offers from multiple airlines, which gives the tool something to compare.